**How do I prove to reviewers that my faster Claude API pipeline still gives good answers? We've never had an eval.**

Build one with the `/claude-api build-eval` subcommand:

```
/claude-api build-eval
```

It creates an eval, a check of answer quality on your tasks, for a project that has none. That is the evidence reviewers need, since an eval is what shows that quality held after a latency change to a Claude API application.

The eval supplies half of the proof. The other half is a measurement showing that the wait fell on this workload, with the current setup timed beside the change on the same tasks from the same client. Until you have both, present your change as a proposal, and label any timings taken without an eval "quality not checked".